The output template of the proposal-builder skill, in Anthropic's Small Business plugin, covers the case where a price line has no comparable past job in the owner's history and nothing in the rate card. Claude shows the proposal as complete except for that gap and makes the ask trivial. The made-up example reads:

```
**USD 12,400 + controls integration** · Everything priced except one line.

Line 4 — Controls integration: $______

No comparable in your history and nothing in the rate card. Give me a number
and this is ready to go. Everything else is built.
```

The line stays blank, and the owner supplies one number.